Analysts who build the full proposal for a prospect need an internal document describing that prospect's accounts. Anthropic's Claude for Financial Advisors plugin supplies a template for this purpose as part of its prospect-intake skill. It is called the analyst handoff template, and it is stored in the anthropics/claude-for-financial-advisors repository on GitHub at `skills/prospect-intake/templates/analyst-handoff-template.md`.